Kofi, a test engineer, needs realistic fake data for a role lookup so that his unit tests run offline. His invented fixture used a plain number as the ID and a bare word for the source, and he suspects both are wrong.

The example response of the Claude API's Get RBAC Role endpoint (`GET /v1/organizations/rbac_roles/{rbac_role_id}`, available to Claude Enterprise organizations only) gives him better values. There, `type` is `"rbac_role"`, and the ID starts with `rbac_role_`. The `display_name` reads "Project Editor". The `source` field is an object with its own `type`, set to `built_in`. These four fields from the example look like this:

```json
{
  "id": "rbac_role_016J8xVtKpDq3Wy9ZmN2hR4s",
  "display_name": "Project Editor",
  "source": {
    "type": "built_in"
  },
  "type": "rbac_role"
}
```

Kofi replaces his number and bare word with these shapes.